Moving SDK code from Claude Models on Google Cloud (Google managed) to Claude Models on Google Cloud (Anthropic managed) means swapping the client, and the name depends on the language. Go code drops `vertex.WithGoogleAuth()` for `googlecloud.NewClient()`. In Java, `VertexBackend` gives way to `GoogleCloudBackend`. Rust goes from `vertex::ClientBuilder` to `google_cloud::Client`, and Ruby from `Anthropic::VertexClient` to `Anthropic::GoogleCloudClient`. A PHP application trades `Anthropic\Vertex\Client` for `Anthropic\GoogleCloud\Client`. For C#, the successor to `AnthropicVertexClient` is `AnthropicGoogleCloudClient`.